Marisol, a dental hygienist, inherited a shoebox of her grandmother's index cards and has been retyping them one line at a time on weekends. After three cards she wants a faster way to get them into a form her cousins can cook from.

The Claude app fits this job because Claude has vision capabilities: it can analyze and understand images, including photos, screenshots, diagrams and handwritten notes. Marisol photographs a card, uploads the picture in a chat with Claude, and writes, "Read this recipe and turn it into something I can share with family." Claude extracts the text from the handwriting, adds helpful context about the ingredients or techniques, and creates a digital recipe card that she can cook from and pass along.